**Q: We've been pasting the same spec prompt into Claude for every feature and it's getting old. Does the AI-native SDLC playbook have a path to automating this?**

Yes, Claude Academy's AI-native SDLC playbook recommends three steps:

1. Run the prompt by hand at first.
2. Codify it as an organization-level slash command.
3. Make acceptance of `intent.md` (the file recording what was asked for) in the intent home the trigger. A non-interactive job fires on the merge, runs the pass with the organization's skills loaded, and commits the requirements and design spec, `spec.md`, as a pull request.

The CI/CD play in Stage 5: Deploy covers the plumbing for that job. Once the job is running, the product owner's first involvement is reviewing the spec.